**Raw SQL access compared with curated reference docs**

Anthropic's article "How Anthropic enables self-service data analytics with Claude" (June 3, 2026) describes two ways of giving an analytics agent knowledge of a warehouse.

**Raw access to prior work.** In one ablation experiment, the data team let its agent grep thousands of files of dashboard, transformation and analyst-notebook SQL. Transcripts showed the agent reading them ahead of every answer, yet accuracy shifted by under a point either way. About 80% of the time, the corpus held the answer to a question the agent missed, and that presence did not predict a correct response. The team took this to mean that structure, the mapping from a question to the right entity, was the bottleneck. It called this its most useful ablation and said the insight redirected months of roadmap.

**Curated per-domain docs.** The team's template, titled "[Domain] Tables", is written for retrieval by an LLM. It opens with a Quick Reference made up of Business Context, Entity Grain (what one row represents) and Standard Hygiene Filter. Dimensions, Key Tables, Gotchas, Best Practices / Common Query Patterns and Cross-References follow. Under Key Tables, every governed table has one brief section stating grain, scope/exclusions and usage: when to use it, when not to, join keys and required filters. Gotchas collects the wrong-answer modes a senior analyst would warn about, while Cross-References directs the agent to neighboring domain docs that own adjacent questions.

**The upkeep that curation requires.** These docs belong to skills, the markdown folders the agent reads on demand, and they describe a data model that changes daily. The team says they are wrong within weeks unless actively maintained. Its offline accuracy slid from ~95% at launch to ~65% over a month before it approached maintenance as an engineering problem.